A freelance developer prefers to type each setup command herself so that she can explain it to her client later. The Archil EDGAR demo in anthropics/claude-quickstarts, which runs analyst agents over SEC filings, can be set up by hand from `managed-agents/self-hosted-sandboxes/archil`:

```sh
pip install -r requirements.txt
ant apply .
cp .env.example .env
# fill in .env
set -a; . ./.env; set +a
python seed.py
./start.sh
```

`ant apply .` creates the self-hosted environment and the agent. In `.env` she fills in `ANTHROPIC_ENVIRONMENT_KEY` (found under Console -> Environments -> Keys), `ARCHIL_API_KEY`, `ARCHIL_REGION`, `ARCHIL_DISK`, `ARCHIL_MOUNT_TOKEN` and `SEC_USER_AGENT`. The `set -a` line loads those variables, `seed.py` loads the EDGAR data sets onto the disk, and `start.sh` polls the environment with 3 workers.

Her client, who wants guidance instead, can run this from the same directory:

```sh
claude "help me set up and run this Archil EDGAR demo"
```